**My `.env` file seems to have no effect**

*I set `ANTHROPIC_AUTH_TOKEN` and `ANTHROPIC_BASE_URL` like I always do, but the SDK client for Claude Models on Google Cloud (Anthropic managed) behaves as if they aren't there. Is it a bug?*

It's intended. That client ignores three environment variables: `ANTHROPIC_API_KEY`, `ANTHROPIC_AUTH_TOKEN`, and `ANTHROPIC_BASE_URL`.

There is also no replacement variable from Anthropic for the credential. To supply one through the environment, use `GOOGLE_APPLICATION_CREDENTIALS`, which belongs to Google's Application Default Credentials (ADC), and point it at a service account key file:

```bash
export GOOGLE_APPLICATION_CREDENTIALS=/path/to/key.json
```

For the base URL, the client reads `ANTHROPIC_GOOGLE_CLOUD_BASE_URL`. When that's unset, it derives the URL from the project, location, and workspace ID.